**Labeling the file format correctly**

A property manager named Grace wants tenants' move-in checklists summarized automatically. Her contractor, Dev, reused a Python script that had been sending PNG screenshots to Claude through the Claude API. He switched the content block's type to `"document"` for the PDF checklists, then paused at the line that still read `"image/png"`, unsure what belonged there.

That line is the media type, the label that names the format of the encoded file. It sits in the `"media_type"` field of the block's `"source"` object. For a PDF the value is `"application/pdf"`; an image value such as `"image/png"` belongs only to image blocks. With both fields updated, Dev's block describes the checklist accurately:

```python
{
    "type": "document",
    "source": {
        "type": "base64",
        "media_type": "application/pdf",
        "data": file_bytes,
    },
}
```

Here `file_bytes` is the checklist PDF encoded as a base64 string.